**Q: I do M&A and some board work. Which corporate-legal plugin commands handle diligence findings, the disclosure schedule and consents?**

The corporate-legal plugin in Anthropic's claude-for-legal repository has a command for each. `/corporate-legal:diligence-issue-extraction` takes a folder in your VDR (virtual data room) and returns findings categorized by your house materiality thresholds. `/corporate-legal:material-contract-schedule` uses diligence findings to build the disclosure schedule in the format of the purchase agreement. `/corporate-legal:written-consent` searches your consents repository for precedent and then drafts a board or committee written consent in your house format. The plugin's README describes every output as a draft for attorney review, not a legal conclusion.